**After a failed CA replacement, the old certificate may still be served**

A replacement of a certificate authority (CA) that failed or stopped partway can leave a Claude Enterprise MCP tunnel proxy, possibly one on an added host, serving the old server certificate. Losing a CA can have the same result. Printing fingerprints may not reveal that old CA, and revoking it would make requests fail immediately. The safeguard is the step "Add an old CA that is still served": copy the old fingerprint from your records onto the list of CAs in use. Release 3.0.0 is the minimum for research preview tunnels.